Before running any Docker Compose quickstart command for self-hosted Claude Managed Agents, confirm that the download is the current release, because the commands don't fit an earlier one. The Anthropic account team provides the current release on request, and the self-hosted upgrade procedure brings an existing running deployment up to it. The test is a look inside the archive: if it has no directory called `compose`, it is an earlier release.